Montgomery County Food Bank's sourcing team noticed that many partner agencies still bought supplemental food from grocery stores at retail margins, according to its Claude customer case study. The team walked one agency through Claude in Excel to see what it bought, where and at what price, then compared those prices with the at-cost rates the food bank gets from retail partners. The food bank reported that this agency, the first to buy through it, moved all of its food buying there and spent 40% less.